**Retention period start for chats (Claude Enterprise)**

Custom data retention on Claude Enterprise plans is based on last observed activity. For a chat, that activity is the last message in the conversation, and the retention period, the time for which Claude stores the chat before deleting it, starts from the time of that message. As an example, a conversation with a 30-day period and a last message at 3PM UTC on March 1 is deleted at midnight UTC on March 31.